**Hot-swapping a secret under a live agent session: supported or not?**

Supported. Claude Managed Agents (beta) re-resolves vault credentials periodically, both during a session and over the vault's lifecycle, so a rotated, archived or deleted credential takes effect in running sessions without a restart.

The same mechanism covers `injection_location`, the setting on environment variable credentials that controls whether the secret is substituted into request headers, the request body or both. Update it mid-session and the new locations apply to the session's subsequent outbound requests. Because re-resolution is periodic, a change reaches the session when its credentials are next re-resolved.